**Computer use: which pixel space are Claude's click coordinates in?**

*My monitor exceeds the image limit, so I shrink screenshots for `computer_toolset_20260801` on the Claude API. What do I do with the coordinates that come back?*

Claude's coordinates refer to the full-display screenshots it was given, not to your physical screen. Resize each screenshot before returning it, remember the scale factor, and divide by that factor before clicking. In this Python example, `scale` is the factor you multiplied width and height by, and `perform_click` is your own click function:

```python
def execute_click(x, y):
    screen_x = x / scale
    screen_y = y / scale
    perform_click(screen_x, screen_y)
```

The toolset accepts no display dimensions, so there is nothing to configure in the request. Shrinking on the way out and rescaling on the way back is the whole job.